Estimates in the `estimated_tokens` field reach a Claude API stream at uneven intervals. The field is a beta addition to `thinking_delta` events, switched on by the `thinking-token-count-2026-05-13` header, and it approximates how many reasoning tokens Claude has produced since the last estimate. Because the spacing varies, a long wait between two values says nothing about the health of the request, and it doesn't mean that the response has stalled.